A feature launch, a milestone or a piece of recognition is announced to a customer with the positive outcome first. The rest of the message ties that outcome to the customer's own goals or use case, proposes next steps for making the most of it, and shows genuine enthusiasm. These four points form the good-news approach of `/draft-response`, the skill for drafting customer-facing responses in Anthropic's customer-support plugin.